Session tool runners exist in three of Anthropic's Claude SDKs: Python, TypeScript and Go. Each one runs the developer's tools in response to the custom tool calls of a Managed Agents session, while the session runs the agent loop. That list is shorter than the one for the general tool runner, which is available in the Python, TypeScript, C#, Go, Java, PHP and Ruby SDKs. Tool runner support for Managed Agents is a beta feature for all models on the Claude API and Claude Platform on AWS.